A copywriter at a fitness app company was puzzled to hear that a search for the company's writing voice would also cover the designers' files. Colors and fonts seemed unrelated to his work.

The discover-brand skill in Tribe AI's Brand Voice plugin for Claude Cowork includes Figma on the grounds that visual brand elements inform voice and tone indirectly. To find the right files, it uses these queries:

- "brand design system"
- "design tokens"
- "brand kit"
- "style guide"
- "component library"

At the component level, the skill looks for files with brand colors and typography scales, for component documentation with usage guidelines, and for content or copy guidelines inside design system docs. So the design files are searched for what they suggest about the voice the copywriter has to write in.